`oauth_exchange` is a value of `inference.credentials.supplier` on a self-hosted Claude Managed Agents server. It serves a model gateway that takes short-lived tokens. The server gets each token in two steps. It first calls an HTTP callback that you build, and the callback returns an assertion, a signed statement that is usually a JSON Web Token (JWT). The server then exchanges that assertion at your OAuth token endpoint and sends the resulting access token to the gateway.

```yaml
inference:
  credentials:
    supplier: oauth_exchange
```

The full block also has an `assertion` section for the callback and an `exchange` section for the token endpoint.